# Worked example: blocking `rm -rf` with the TypeScript Claude Agent SDK

A developer wants a refactoring agent whose Bash commands are inspected first. The project already defines filesystem hooks, which are shell commands in `.claude/settings.json` that interactive Claude Code sessions also use. The new check will be a programmatic hook, a callback that runs inside the application process. The SDK runs both kinds side by side.

```typescript
import { query, type HookInput, type HookJSONOutput } from "@anthropic-ai/claude-agent-sdk";

const auditBash = async (input: HookInput): Promise<HookJSONOutput> => {
  if (input.hook_event_name !== "PreToolUse") return {};
  const toolInput = input.tool_input as { command?: string };
  if (toolInput.command?.includes("rm -rf")) {
    return {
      hookSpecificOutput: {
        hookEventName: "PreToolUse",
        permissionDecision: "deny",
        permissionDecisionReason: "Destructive command blocked",
      },
    };
  }
  return {};
};

for await (const message of query({
  prompt: "Refactor the auth module",
  options: {
    settingSources: ["project"],
    hooks: {
      PreToolUse: [{ matcher: "Bash", hooks: [auditBash] }]
    }
  }
})) {
  if (message.type === "result" && message.subtype === "success") {
    console.log(message.result);
  }
}
```

The first line of the callback narrows the type. `HookInput` is a discriminated union keyed on `hook_event_name`, and testing that field gives TypeScript the `tool_input` shape belonging to `PreToolUse`.

Two commands show the two outcomes. For `rm -rf build`, the callback returns `permissionDecision: "deny"`, the call is blocked, and Claude receives "Destructive command blocked" as the reason. For `ls src`, the callback returns `{}`. An empty object is no decision, so the normal permission flow determines what happens to the command.

In the options, `settingSources: ["project"]` loads the hooks from `.claude/settings.json`, while the `hooks` entry attaches `auditBash` to Bash calls through a plain object with `matcher` and `hooks` fields.